**Q: I've heard Claude can be connected to Miro. What does that connection let it do?**

The Miro connector for Claude, listed on the claude.com marketplace, links Claude to Miro boards. Its tagline is "Access and create new content on Miro boards", and the listing describes two basic jobs. One is working with boards that already exist, which Claude can summarize. The other is building new boards from scratch. A team might ask Claude to sum up a planning board that has filled up with notes, or ask it to create a fresh board for an upcoming session. The marketplace page for the connector has an "Add to Claude" link.